**Targeted emit with `subscription_id` in MCP Events**

Targeted emit sends an event to one specific subscription, identified by its ID. It appears in the non-normative SDK guidance of SEP-3415, the Model Context Protocol (MCP) Events Extension (2026-10-05), as a `server.emit()` call with a `subscription_id` argument. It is appropriate when the server has set up an upstream listener per subscription and so already knows where the event belongs. The Python example forwards a Slack message:

```python
async def on_slack_message(subscription_id, message):
    server.emit(Event(
        name="slack.message",
        data={"text": message.text, "channel": message.channel, ...}
    ), subscription_id=subscription_id)
```